Knowledge work lives in local files and folders, in cloud apps like Slack and Google Drive, and in the browser. Anthropic's desktop product for letting Claude act as an agent in all of those places is Claude Cowork, which connects to the cloud apps and reaches the browser through Claude in Chrome. The counterpart for developers is Claude Code, the agentic harness for software work, and Cowork fills the matching role for knowledge work.